Swapping models looks like a small change to the developer of a hotel chain's review summarizer, which runs on Claude in Microsoft Foundry. The chain's Azure subscription already has Anthropic's no-retention arrangement, so she assumes the replacement model will be handled just like the current one.

First she should check whether the replacement is one of Anthropic's Covered Models, a group with its own retention rule. Covered Models require 30-day data retention unless the customer qualifies to use them with zero data retention.

The subscription's existing arrangement, legacy zero data retention (Legacy ZDR), doesn't settle whether the chain qualifies. Even with Legacy ZDR enabled, she asks the Anthropic account team. If the chain uses the model on Foundry with 30-day retention, she follows the "Data retention practices for Covered Models" support article.